Testing an MCP OAuth credential from a shell against `api.anthropic.com` takes an empty POST request with no JSON payload. Four headers travel with it: `Content-Length: 0`, `anthropic-version: 2026-10-21`, the Managed Agents beta value `anthropic-beta: managed-agents-2026-04-01`, and an `Authorization` header carrying the API key as a bearer token. With `$VAULT_ID` set to the vault holding the credential and `$CREDENTIAL_ID` set to the credential, the command reaches the Claude API's beta `mcp_oauth_validate` endpoint.

```bash
curl https://api.anthropic.com/v1/vaults/$VAULT_ID/credentials/$CREDENTIAL_ID/mcp_oauth_validate \
    -X POST \
    -H 'Content-Length: 0' \
    -H 'anthropic-version: 2026-10-21' \
    -H 'anthropic-beta: managed-agents-2026-04-01' \
    -H "Authorization: Bearer $ANTHROPIC_API_KEY"
```